Why would a zero data retention (ZDR) customer's status sit under a field named for Enterprise Frontier Safeguards (EFS)? The two programs share a single eligibility mark on the user profile, so a platform reads `programs.efs.status` (C# and Go: `Programs.Efs.Status`) for ZDR customers as well. The sharing extends to how the mark is made: for either program, the platform supplies identical `policy_attestations` together with the `platform-efs-attestation-2026-11-05` beta.